Before building a prebuilt Zoom video interface on the web, a developer needs a modern browser that supports WebRTC and a way to generate JWT tokens on the server. The project also needs credentials for the Zoom Video SDK, which come from the Zoom Marketplace, and a React version that suits the installed package (its peer dependencies say which, and React 18 is a common answer). These four items form the prerequisite list for the Zoom Video SDK UI Toolkit in the Zoom plugin's `ui-toolkit/web` skill.